**Q: A colleague says `low` and `medium` effort are only for throwaway experiments and that production should never use them. Is that true for Claude Opus 5?**

Your colleague's rule doesn't fit this model. On Claude Opus 5, `low` and `medium` effort produce strong quality while using a fraction of the tokens and latency of the higher settings. Effort is the parameter that governs how much the model thinks.

The recommendation is to use these two levels liberally and to treat them as your primary control over token cost and response time. The condition is that quality holds for your task, and your own evals decide that. Begin at the default, `high`, test the lower levels on real cases, and keep them wherever results stay good.